**Q: Can a Claude Code mod change what Claude reads or what the user sees on screen? Which hooks give that away?**

Check the `hooks:` lines from `claude plugin validate` for these three. `session.append` can rewrite each conversation row before it's stored, such as the text of a tool result, except rows the built-in guard (Claude Code's policy mod) passes over and rows holding a skill from an MCP server. `skill.prompt` can change a skill's text before Claude reads it, including a skill from an MCP server; where the guard loads, a user's mod doesn't run this hook by default. `ui.render{component=AskUserQuestion}` can redraw the dialog Claude uses to ask the user a question, for instance showing its own text above it.